**My colleagues work in PowerPoint. If I make a presentation with the Beautiful.ai plugin in Claude, I can get it out in that format, can't I?**

Yes. PowerPoint is one of two export formats named in the Beautiful.ai plugin's listing in the Claude marketplace, and PDF is the other. Exporting a file isn't the only way to take a deck further, either. The listing also says you can share the deck, or open it in the editor. For colleagues who work in PowerPoint, that export is the direct route, while the PDF export, sharing and the editor remain available for the same deck.